**How Office agents build the collector address and headers**

Given `https://otel-collector.your-domain.com/`, the Office agents add-in drops the trailing slash and sends traces to `https://otel-collector.your-domain.com/v1/traces`. Given an empty value or none, it configures no custom OpenTelemetry collector and keeps its default behavior. In direct provider deployments on Microsoft Office (Amazon Bedrock, Google Vertex AI, or a gateway), the key holding this HTTPS base URL is `otlp_endpoint`. Authentication headers are optional, use the `key1=value1,key2=value2` form known from OpenTelemetry's `OTEL_EXPORTER_OTLP_HEADERS` environment variable, and belong in `otlp_headers`.